**The prefix check and request parameters**

The prefix check runs on the Claude API and some cloud platforms when a request sends thinking blocks back to a model with preserved thinking, such as Claude Opus 5.6 or Claude Sonnet 5.5. It compares a block's prefix, meaning the content that came before the block, with what was recorded when Claude produced it. Only `system`, `tools`, and messages are compared. Request parameters sit outside that comparison: `model`, `effort`, `max_tokens`, `tool_choice`, `metadata`, `thinking.display`, and other parameters can differ between requests without counting as a change or making the check fail.